Rosalind builds internal reports at a logistics firm on a Claude Enterprise plan. Her weekly dashboard already pulls numbers on chat activity and coding work, but for the teams running tasks in Claude Cowork she has been copying figures off the admin screen by hand every Monday.

She can stop copying. Cowork analytics are available in the Analytics API alongside Chat and Claude Code data, so the same programmatic source that feeds her existing dashboard also covers Cowork. The Analytics API is an Enterprise feature that gives programmatic access to the usage and engagement metrics shown in the analytics dashboard. The organization's Primary Owner has to have turned it on and created a key with the `read:analytics` scope under Organization settings > API. For a quick look without code, the dashboard page at Analytics > Cowork shows Cowork sessions per day and active users.